"The search should be fast and intuitive," reads a line in a spec for a library's catalog app. The librarian who wrote it thinks the goal is obvious; the contractor testing it has no idea when to mark it passed. Anthropic's product-management plugin covers this in its write-spec skill, which produces feature specs and product requirements documents (PRDs). Acceptance criteria, the checks that confirm a requirement works, should avoid ambiguous words. The skill names three examples: "fast", "user-friendly" and "intuitive". Its instruction is to "define what these mean concretely". The same list of tips asks that every criterion be independently testable, and an undefined adjective gives a tester nothing to verify. For the catalog app, the librarian would replace "fast" with a stated expectation for search, and "intuitive" with the specific behavior a patron should see.